The aia-generation skill in Anthropic's claude-for-legal AI governance plugin (ai-governance-legal) singles out the EU AI Act for particular care. It notes that the Act's article numbers shifted during consolidation. For that reason it says every pinpoint citation to the Act, meaning a citation to a specific article or similar exact location, should be verified against the Official Journal text. When such citations come from model knowledge, they carry the `[verify-pinpoint]` tag.